Member-to-member invites let people in a Claude Team or Enterprise organization invite teammates by email even when they are not admins. With the feature enabled, any member opens the invite flow from the account selector in Claude, enters a teammate's email address and submits it. The address must match one of the organization's allowed domains. Invitees added this way are assigned the default member role and placed in the lowest available seat tier.